The size and timeout limits for connectors apply to tool calls that go through a Claude Enterprise MCP tunnel. Under those limits, a single tool call can run for up to 240 seconds. An MCP server behind a tunnel has to fit that call length, so each of its tools should finish its call within that time.